**Where can I see everything Claude has been doing across all our Slack channels? I have the Admin role and can't find a log.**

That overview exists, but it's limited to Owners, which explains why you can't open it. In Claude Tag (in beta on Team and Enterprise plans), the page lives at **Organization settings > Claude Tag > Activity**. It shows each task Claude has across the whole organization, whether scheduled or one-time. It also records every network call made using Agent Identity. If you need that information, ask one of your organization's Owners to open the Activity page and check it for you.